# Onboarding conversation: adopting the Managed Agents reference tool loop

*A new engineer asks a teammate about their TypeScript service for Claude Managed Agents (beta).*

**Why does this service use Anthropic's reference custom tool loop?**
Real users depend on it, some calls wait for approval, and the report generator takes over 325 seconds. Approval or that duration is the case the loop is meant for. It needs `@anthropic-ai/sdk` 1.19.0 or later, where permission policies on custom tools first appeared.

**Where are the types?**
Under `Anthropic.Beta.Sessions`. We send `BetaManagedAgentsEventParams` and receive `BetaManagedAgentsStreamSessionEvents`. Calls are `BetaManagedAgentsAgentCustomToolUseEvent`, `BetaManagedAgentsAgentToolUseEvent` or `BetaManagedAgentsAgentMCPToolUseEvent`.

**What if a user's approval fails to reach the server?**
The client is built with `client.withOptions({ maxRetries: 10 })`, and a second retry layer wraps this call:

```typescript
await sessions.events.send(session.id, { events: [event] }, { signal });
```

A 408, 409, 429, 5xx or missing status waits ten seconds, in a sleep that the signal can abort, and tries again. A 401 or 403, an abort, or an error that isn't an `Anthropic.APIError` is thrown. Any other status below 500, for instance on an archived session, drops the event.

**Could someone else answer in the meantime?**
Yes. The first processed `user.tool_confirmation` for a call is the decision, whether it came from us, another client or an earlier run of this process. An allow also closes a prompt that is still open.

**Could a script approve itself?**
It could if it can use an API key, a Claude API access token or a self-hosted worker's cloud credentials. We keep those away from scripts. A team that cannot do so records the user's answer before sending it and runs an `ask` call only when the record allows it.